**For Zoom SMS consent policies, I assume create and delete go to the base path, and the ID path is for reading or editing one policy. Correct?**

That matches the Zoom Number Management API as the Zoom plugin's reference in `anthropics/knowledge-work-plugins` records it. On `/number_management/sms_consent`, GET lists SMS consent policies (`ListSMSConsents`), POST creates one (`CreateSMSConsent`) and DELETE deletes policies (`DeleteSMSConsents`). On `/number_management/sms_consent/{consentId}`, GET retrieves a single policy (`GetSMSConsent`) and PATCH updates it (`UpdateSMSConsent`). No DELETE method is listed for `/number_management/sms_consent/{consentId}` itself. These five operations are part of the SMS Consent tag, which has eight in total.